**Why a cloud session can't be shared or asks for sign-in again**

You can't share a Claude Code cloud session, and a browser or Desktop app that isn't yet trusted asks you to sign in again when you open it. One cause of both symptoms is that you connected a computer to the session, allowing Claude to use a folder on it. Such a session is unshareable and opens on trusted devices only, and it remains so even after you select **Disconnect**.